**Worked example: a wall-thickness sweep with design-space-explore**

Suppose an engineer using the Claude for Manufacturing plugin has a bracket open in Autodesk Fusion desktop and says, "try different wall thicknesses." That phrasing is one of the triggers for `design-space-explore`, the skill that generates CAD variants from an existing model.

Before building anything, Claude loads `reference/parametric-check.md`. The skill requires this at Step 2 every time. If wall thickness turns out not to drive the bracket's geometry, the run ends there with a report.

Assume the check passes. From Step 3 through Step 7, Claude works from `reference/variant-generation.md`, which handles confirming the plan, generating and the manifest. Claude shows the engineer the range and the resulting number of variants, and waits for agreement. A variant that fails to regenerate at an extreme thickness is reported and kept, and the batch continues.

When it emits the results, Claude loads `../../shared/contracts/variant-manifest.md`. This shared contract specifies the precise manifest shape expected by `trade-study-report`. Each bracket variant gets a row, including failed or skipped ones, and a mass the model could not compute is left absent instead of recorded as zero.

The manifest then heads toward `trade-study-report`, which `design-space-explore` feeds directly even though it sits outside the plugin's named chains. The pairing mirrors how `daily-production-report` receives output from `breakdown-diagnosis` in Chain 4. Between the two design skills, an analysis tool or a person evaluates each variant, since `design-space-explore` performs no analysis itself.